**`ANTHROPIC_BASE_URL` in a spawn script's environment**

`ANTHROPIC_BASE_URL` differs from the other variables that a Claude Managed Agents (beta) spawn script sees, the script being the one that launches a self-hosted sandbox for a session. It arrives only when you have set it on the poller's host. The poller, `ant beta:worker poll --on-work`, supplies four variables itself when it calls the script: `ANTHROPIC_WORK_ID`, `ANTHROPIC_ENVIRONMENT_ID`, `ANTHROPIC_SESSION_ID`, and `ANTHROPIC_ENVIRONMENT_KEY`. The last one, the environment key, stays on the host and out of the sandbox.